Before a demand letter goes out under her company's name, a general counsel at a furniture maker asks what exactly her team should have checked. The cease-desist skill in the ip-legal plugin, from Anthropic's claude-for-legal repository, puts five confirmations in its pre-delivery gate, the warning displayed before a cease-and-desist draft is delivered:

1. The rights are valid: registered, as pulled from the register and not assumed, or solidly common law with evidence of acquired distinctiveness.
2. The claim is colorable, meaning a reasonable practitioner would make it on these facts.
3. The demand is proportionate, asking for relief the conduct warrants and not everything.
4. Whoever has authority to start a fight has approved.
5. The Step 5.5 counterparty diligence, the background check on the recipient, was presented and confirmed. The gate marks this one "Not conditional. Required."